**`customer-key-setup.md`**

`customer-key-setup.md` is the set of instructions that a platform using Enterprise Frontier Safeguards (EFS) on Claude Platform sends to a customer who will create their own encryption key. It is a template that needs three edits before sending:

1. Replace every `<ORGANIZATION_UUID>` with the ID of the organization that carries the customers' traffic.
2. Replace every `<USER_PROFILE_ID>` with the user profile ID of the customer receiving the file.
3. Add where the customer should send the key's details.